**Status line scripts in Claude Code: short output, cached commands**

A status line script fills the bar at the bottom of Claude Code, and two habits keep it working well. Keep the output short, because the status bar has limited width and long text may get truncated or wrap awkwardly. Cache slow operations as well: the script runs frequently during active sessions, so a command like `git status` can cause lag.